An IT help desk tool logs every password reset that an agent performs. Its developer wants each log line to show which employee started the agent's session, and has been asking the agent to pass a name as a tool argument. Agent tokens from a self-hosted Claude Managed Agents server can carry that information.

With `agent_identity.actor.enabled` (`CMA_AGENT_IDENTITY__ACTOR__ENABLED`, default `true`), the server adds two claims to the token of a tool call. `actor_sub` is the subject of the caller that created the session. `actor_iss` is the `issuer_url` of the `auth.issuers` entry, the OpenID Connect issuer, through which that caller signed in.

Neither claim means that the caller approved the call, so the log should say "session created by". One sign-in setting matters: if the issuer's `subject_claim` is something other than `sub` or `oid` and `stable_subject` is `false`, tokens omit both claims.